`timeout_error` is the `result.error.type` reported when a dynamic workflow run in Claude Managed Agents (beta) outlives its lifetime. A run is one execution of a workflow that the agent starts inside a session, and its lifetime is 24 hours by default. The agent can give a run a shorter lifetime, while client code can't set the value. Pausing a run might not stop its lifetime from passing, so a paused run can also end with this error.